**Can we tag Claude for Government telemetry so our collector knows which environment a record came from? I assume an organization's tags just get added to the tenant's.**

Tagging is what **Telemetry resource attributes** is for. On the admin portal's **Config** page, it adds labels, such as your agency or environment name, to every telemetry record each product sends, so the collector can tell where a record comes from. It applies to all products and is not set by default.

The assumption about adding is wrong, though. A list set at an organization or group replaces the inherited list. If the tenant sets an agency label and an organization sets only an environment label, the agency label no longer applies there, so repeat it in the organization's list.